Sofia, a product analyst, has two small frustrations with Claude Code. A skill from a plugin gets called by its short name and fails with an error. Later, reading an artifact's database into a temporary file for the session pauses to ask her for folder approval.

Claude Code 2.1.269 addressed both. The Skill tool's "Unknown skill" error now names the plugin skill's full name when a bare name matches exactly one plugin skill. In that case the error message itself shows the name to use. The improvement is tied to a single match.

For the second problem, artifact database reads that save into the session scratchpad no longer stop for working-folder approval. The change covers reads whose destination is the scratchpad, so Sofia's read continues without that pause.